**Minimum audit before the first paid pass**

The minimum audit of a newly built eval runner and grader for a Claude-powered app has four items:

1. An oracle (must-pass input or reference answers) and a null (empty or constant output) sent through the runner and grader.
2. Bad answers fed to the judge, if a model grades.
3. An induced API error.
4. The pilot's noise floor compared with the hoped-for change.

It takes minutes and catches most wiring bugs before they cost a full pass.